**Q: I have an idea for a website but honestly no clue where to begin. I read that the Build with WordPress plugin for Claude can walk you through it. Is that right?**

Yes. Build with WordPress, a plugin in the Claude plugin marketplace on claude.com, includes a guided site builder. According to its listing, the builder "takes you from an idea to a working site." An idea is the starting point it is described as working from, and a working WordPress site is the stated result. The guided site builder is one of several parts of the plugin, which also includes a site auditor and skills for WooCommerce and Jetpack.